**`BetaSkill` and `BetaContainerSkill` in the Anthropic PHP SDK**

`Anthropic\Beta\Skills\BetaSkill` names the Skill object returned by `create()`, `retrieve()` and `list()` on `$client->beta->skills`. It took that role in version 0.45.0 of the Anthropic PHP SDK (2026-08-31), replacing `SkillNewResponse`, `SkillGetResponse` and `SkillListResponse`. The older `Anthropic\Beta\Messages\BetaSkill` was a different thing, a container skill reference with `skillID`, `type` and `version`, and 0.45.0 renamed it `BetaContainerSkill`.

```php
use Anthropic\Beta\Skills\BetaSkill; // the Skill object
```